A property management firm built a tool that drafts replies to tenant maintenance requests with the Claude API. Its operations manager wants to know which plan to pick and whether today's ceilings are permanent.

There is no plan to select by hand. The Claude API groups its limits into usage tiers, and each tier carries its own spend limits (the most an organization can be charged for API usage in a month) and rate limits (requests and tokens per minute). Placement on a tier happens automatically for the firm's organization.

The starting tier is not fixed either, because an organization can move up to a higher tier over time. The manager's honest answer to leadership is that the current limits reflect the tier the organization holds now, and the Claude Console shows those values on its Rate limits and Spend limits pages.